A `null` expiry on an MCP tunnel certificate in the Claude Admin API means that the certificate does not expire, and a `null` archive time means that it has not been archived. When set, those values are RFC 3339 datetime strings like `2024-11-01T23:59:27.427722Z`, held in `expires_at` and `archived_at`. The registration time uses the same format in `created_at`. All three belong to `BetaOrganizationTunnelCertificate`, the response of the deprecated beta endpoint Create Tunnel Certificate.